**Q: My understanding is that the SingleStore plugin for Claude Code has a skill for design and performance questions, such as rowstore versus columnstore. Correct?**

Correct. That skill is `singlestore-knowledge`, and it covers SingleStore fundamentals and performance. Rowstore versus columnstore is one of its listed topics. The others include architecture (aggregators, leaves and Helios clusters), shard keys and sort keys, reference tables, indexes, projections, and MySQL compatibility gaps. It is one of three skills in the official plugin that SingleStore makes for Claude Code, alongside `singlestore-cloud-deploy` for cloud deployment and `singlestore-integrations` for connecting apps, drivers and tools.